Sofia is building an internal dashboard that colors bot identities differently once they are retired. She searches the JSON for a status flag or a true/false field and finds none.

In the Claude API, the `ServiceAccount` object signals this with `archived_at`. A service account is a named non-human identity in the organization, and this object is what `POST /v1/organizations/service_accounts` returns. The field is either a date-time string or null, and if it is set, the service account is archived. An archived account carries a value like this one:

```json
{
  "archived_at": "2019-12-27T18:11:19.117Z"
}
```

Sofia's rule is therefore a null check: any timestamp in `archived_at` gets the retired color. To show who did the archiving, she can display `archived_by_actor_id`, which holds a `user_` or `svac_` tagged ID, or null.